Before presenting to his company's leadership, an analyst worries about one thing. If he asks an assistant how AI agents are being used on company devices, he wants to know whether the reply reflects what is really happening or is a guess built on old information.

The Origin plugin's listing in the Claude marketplace speaks to that concern. It claims that every answer comes from the user's real data, "never inferred, never stale." The basis the listing gives is that Origin Analytics connects Claude to live endpoint telemetry, the data reported from the organization's devices, through a typed analytics graph of endpoints, identities, sessions, prompts, and files. The wording is Origin's own claim about its product, so the analyst should attribute it to Origin when he repeats it in his presentation.